**Q: I've been assigned a feature in a part of our codebase I've never touched, and I don't even know what to ask Claude Code. Is there a technique for that?**

Try a "blind spot pass," a pattern from "A field guide to Claude Fable 5" (claude.com, July 6, 2026). You ask Claude to find and explain your unknown unknowns, the things you haven't considered at all. The author suggests it for unfamiliar work, such as a new part of the codebase or iterating on a design, where you may not know what questions to ask, what good looks like, what historical work exists or what potholes to avoid. The author uses the literal words "blind spot pass" and "unknown unknowns," and says context on who you are and what you know is usually important.